**Header and parameter for compaction on demand?**

*Adding on-demand compaction to a Claude API integration. What are the exact identifiers?*

Compaction on demand is in beta and uses two identifiers:

- Beta header: `compact-2026-09-04`
- Parameter: `compaction`, which sits at the top level of the request

This is the kind of compaction in which your application sends a request for a server-written summary of the older turns, then puts the returned block first in `messages` in place of the messages it summarizes.

The Claude API's other kind, compaction at a token threshold, is also in beta and has a beta header of its own, so `compact-2026-09-04` is the header for the on-demand kind specifically.